Words typed by someone you do not trust take on your authority once you pass them along in a `user.message` event. In the Claude Managed Agents beta, the server reads such relayed input as your own intent when it evaluates calls under the `auto` permission policy, and it may allow a call because of it. List the tools that this person should not run unreviewed, and configure each of them with `always_ask`.